# Generated Code and Hand-Written Code in the Anthropic SDK for Go

Most of the Anthropic SDK for Go, the library that gives Go applications access to the Claude API, is generated code: a code generator produces it. The CONTRIBUTING.md file of the anthropics/anthropic-sdk-go repository explains what this means for anyone who edits the SDK by hand.

A manual modification is not lost when the generator runs again, because modifications persist between generations. The cost is that a manual patch and a change from the generator may collide, and the result is a merge conflict.

Two directories are outside the generator's reach. It never modifies the contents of `lib/` or `examples/`. For `examples/`, CONTRIBUTING.md adds that all files there can be freely edited or added to. A new example goes in its own directory, at `examples/<your-example>/main.go`, and has this shape:

```go
package main

func main() {
  // ...
}
```

The example is then run with this command:

```sh
$ go run ./examples/<your-example>
```

The licensing terms are written for contributions to the repository in general. CONTRIBUTING.md states: "By contributing to this repository, you agree that your contributions are licensed under the Apache License, Version 2.0". The license text is in the repository's `LICENSE` file.